A missing `transparency_log_leaf_index` key is how the Compliance API Activity Feed represents an Access Transparency event that has no leaf, that is, no entry in the organization's transparency log (beta). The feed drops the key from the event instead of setting it to `null`. Even so, a robust verifier gives an absent key and a `null` value identical treatment.